Rosa maintains a small scheduling app and has heard that Claude can be handed coding work from a browser tab. She wants to know when that started and who could use it at first.

The feature she has in mind is Claude Code on the web. Anthropic introduced it on October 20, 2025, describing it as "a new way to delegate coding tasks directly from your browser." At launch it was in beta as a research preview, and access was open to Pro and Max users.

Those terms describe the launch day only. An update from Anthropic dated September 23, 2026 said that the feature, by then called cloud sessions, was generally available. The October 2025 conditions, a research preview for Pro and Max users, are therefore where it began.